In Anthropic's Small Business plugin, the inbox-manager skill's triage rules treat deadlines, legal matters and promises as grounds for the "Needs you" bucket, which holds email the owner must personally handle. Hard deadlines include permits, insurance renewals, tax notices and bid due dates. Legal or regulatory items include contracts, lien notices, agency letters and subpoenas. A commitment already promised also qualifies, as when the owner said "I'll get you a number Wednesday" and it is now Wednesday.